# Decision guide: audit log export or the Activity Feed for Claude Desktop?

An organization that manages Claude Desktop in the Enterprise Admin Console has two ways to review administrator activity. The audit log export is a zipped CSV file of events. The Activity Feed is the audit record that the Compliance API keeps.

| | Audit log export | Activity Feed |
| - | - | - |
| Who starts it | Owner or Primary Owner | Primary Owner |
| **Compliance API** switch | Not needed | Must be on |
| API key | Not needed | Needed |
| Example events | Invitations, role changes, group changes | Claude sign-ins, a member's role change, saves of the Claude Desktop configuration and permission policies |
| Time covered | Dates within the past 180 days | From when the switch is turned on |

**Choose the export** when the question is about membership, such as who was invited or whose group changed last month. It needs no setup. The file arrives by email as a download link, and the link expires after 24 hours, so download it promptly.

**Choose the Activity Feed** when you need changes that the file omits. New API keys and saves of the Claude Desktop configuration and permission policies are among the administrator changes missing from the export. The feed records them, but its record begins only when the Primary Owner turns on the switch.

**Check before choosing the feed.** The **Compliance API** switch is not limited to one organization. It starts Compliance API recording in every organization under the same parent organization, so find out first what it captures in your other organizations.